**A `role: "system"` message in the history widens the cleanup**

A conversation with Claude Fable 5.2 includes a `role: "system"` message, and after an edit the Claude API rejects one of its thinking blocks as "bound to a different conversation." Here all thinking blocks have to go, including those earlier than the rejected one. Consecutive messages from the same role call for the same full removal. In a history with neither trait, the cut begins at the block the error identifies (`messages.N.content.M`) and runs through each later thinking block. A single retry follows. This procedure is the stripping recovery for the history-editing 400.